**Scroll, zoom, press Tab: what happens when the scroll fails**

One response from Claude Opus 5.5 holds three computer use calls: `scroll`, then `zoom`, then `key` with `"text": "Tab"`. The scroll fails. The zoom region and the key press were chosen for a screen that had scrolled, so your application runs neither. It reports the scroll's own error, then answers the other two calls with `is_error: true` and the content "Not executed: an earlier computer action in this turn failed." That is how any batch action, meaning several calls in one turn, is handled with the Claude API's `computer_toolset_20260801` toolset.